**Finding the KMS key behind an external key config**

*I manage our AWS side. When I list external keys with the Claude API, where do I read which KMS key and IAM role a config points to?*

Look inside `provider_config` on each item. In the example response for the List External Keys endpoint (`GET /v1/organizations/external_keys`), an AWS key's `provider_config` has four fields:

```json
"provider_config": {
  "kms_arn": "arn:aws:kms:us-east-1:111122223333:key/abcd1234-5678-90ab-cdef-000011112222",
  "type": "aws",
  "region": "us-east-1",
  "role_arn": "arn:aws:iam::111122223333:role/anthropic-cmek"
}
```

`type` is `"aws"`, `kms_arn` holds the ARN of the AWS KMS key, `region` gives the region (`"us-east-1"` here), and `role_arn` holds the ARN of an IAM role. The ARNs and region shown are example values.